**Which parts of skills support depend on the agent's design?**

Two developers building very different agents, one local and one cloud-hosted, still write the same core integration when they add Agent Skills support. Their code diverges on two factors only: the location of the skills and the means by which the model reaches skill content. Covering all possible combinations is unnecessary. Each developer picks the approach that matches their own agent and can leave the other scenarios unimplemented.